Which credential should code present when it reaches Claude through a cloud provider? It uses the credentials of the cloud platform it is calling through. This rule covers Claude Platform on AWS, Claude Models on Google Cloud and Claude in Microsoft Foundry, along with both Amazon Bedrock offerings: Claude in Amazon Bedrock (`bedrock-mantle`) and Claude on Amazon Bedrock (`bedrock-runtime`).